**I'm a solo litigator. Is the Litigation Legal plugin only for big firms, and what does it cover?**

It suits a solo practice too, because the Litigation Legal plugin adapts to how you work litigation, whether in-house, at a firm or solo. It is one of twelve practice-area plugins for legal teams, and it is the suggested starting point for legal research memos in Claude Cowork. On the management side, it handles the litigation portfolio: matters, deadlines, holds, demands and outside counsel. On the production side, it does claim charts (patent and civil), chronologies, depo prep, privilege logs and brief drafting.